A changed `RoleDigest` in the CloudFormation deploy command can cause "Anthropic could not assume the verify role" in Enterprise Frontier Safeguards (beta) **Test setup** for an Amazon S3 bucket. Open the stack whose deploy succeeded and read **Created time** on its **Stack info** tab. If that's when you first deployed for this bucket, delete the stack. Its bucket and KMS key stay behind. Delete that unused bucket, along with any failed stack bearing the name in the **Connect storage** dialog's command. Finally, run the dialog's command with the dialog's file.